**AI Fluency for Scientists (beta): an overview of the Claude Academy course**

AI Fluency for Scientists is a beta course on Claude Academy, built as a structured program that teaches an AI-fluent way of approaching your work. It contains 40 lessons and takes about 3 hours. No completion badge is awarded. Individual lessons run 2 to 7 minutes, and most of them are hands-on exercises done in Claude.

The intended learner is a working scientist in the life sciences, whether the work is at the bench, computational or clinical. Prior AI experience is not required.

Three abilities are the stated outcomes. A learner who finishes can get help analyzing sensitive data without sharing that data, can ask for answers that are checkable because the code, assumptions and sources are shown, and can hand off a whole workflow and test whether its result deserves trust.

Learners also build three things:

- a workspace where Claude already knows their research, so they stop explaining it
- an agent that finds the new papers in their field and reports every week
- a five-task benchmark that shows whether a new model is better at their work

The lessons are grouped into six sections:

1. Lay the groundwork
2. Give AI the context and goals it needs
3. Build good habits for working with AI
4. Learn to work agentically
5. Find the edge of Claude's evolving capabilities
6. Set benchmarks for the progress that matters to you

The third section teaches seven habits that apply to any task and any AI tool, not only Claude.